Before fixing an outage of Claude across his retailer's Slack Enterprise Grid, a platform administrator blocks out an afternoon. He assumes that reinstalling the app will wipe its configuration and break the link to the company's Claude organization, so he starts taking screenshots of every setting.

The precaution that counts is the order of operations. For Claude Tag on Enterprise Grid, the Claude app should be reinstalled over the existing app with no uninstall beforehand, because installing over the top is what brings the existing settings along. The pairing, meaning the connection between Slack and the Claude organization, also survives the reinstall. After a Slack org owner or org admin completes **Install to entire organization**, a normal reply to an `@Claude` mention means the work is finished. Pairing needs to be redone only if Claude replies that the workspace isn't set up.